**`icon.png` in an MCP Bundle**

`icon.png` is the standard file name for the icon of an MCP Bundle (`.mcpb`), the zip archive that installs a local MCP server as a Claude Desktop extension. Including an icon is optional but recommended. The developer places the file in the bundle root and references it in `manifest.json`, the bundle's required metadata file. A custom path is also allowed, in which case the icon sits at the specified location.